**Design memo: a "deep research" toggle for an agent on `claude-opus-5-6` (Claude Messages API)**

**Requirement.** Our product has a session-level mode. While it is on, the agent may start multiagent workflows automatically. These are expensive, so consent must be explicit and must end when the mode ends.

**Mechanism.** We use mid-conversation system messages, meaning `{"role": "system"}` entries appended to `messages`. Three kinds are sent: a grant of standing consent when the mode turns on, a brief refresher every several turns, and an exit notice when the mode turns off.

```json
{"role": "system", "content": "Deep research mode is on. You may launch multiagent workflows without asking first."}
```

**Why the `system` role.** `claude-opus-5-6` would follow the same text in a user turn, but it would read as the end user's request. The mode is a fact asserted by us as operator. System instructions take precedence in a conflict, so a constraint such as the exit notice holds even when the end user asks otherwise.

**Why append.** The notices go at the end of the history and not into the top-level `system` field. The earlier prefix is unchanged, so its prompt cache entry continues to match and only the notice is processed as new input.

**Related reminders.** The harness also emits short nudges after each batch of tool results, for example "the user hasn't heard from you in a while." These must not stack up. We send them as turn-scoped system messages: each one renders for one turn and is free after that. The model gets only the newest nudge, and we never have to remove anything from the history.